**`archived_at` and the lifecycle attributes of `anthropic_federation_rule`**

`archived_at` is a read-only string on the `anthropic_federation_rule` data source in the Anthropic Terraform provider. If it is set, the federation rule is archived and rejects token exchange. The data source also reports `created_at` and `updated_at` for when the rule was created and last updated. Three further attributes, `created_by_actor_id`, `updated_by_actor_id` and `archived_by_actor_id`, hold the tagged ID (`user_` or `svac_`) of the actor behind each action.